**Commit-message sample for the Examples Pattern**

The Examples Pattern (providing input/output pairs in a skill) is illustrated in the skill-creator skill's `output-patterns.md` reference, in Anthropic's anthropics/financial-services repository, with a commit-message instruction. It gives two pairs and then states the style rule:

````markdown
## Commit message format

Generate commit messages following these examples:

**Example 1:**
Input: Added user authentication with JWT tokens
Output:
```
feat(auth): implement JWT-based authentication

Add login endpoint and token validation middleware
```

**Example 2:**
Input: Fixed bug where dates displayed incorrectly in reports
Output:
```
fix(reports): correct date formatting in timezone conversion

Use UTC timestamps consistently across report generation
```

Follow this style: type(scope): brief description, then detailed explanation.
````